A veterinary clinic's scheduling assistant is in the planning stage. It should look things up online, read pages, run small calculations and remember notes. The engineer, working from a 2025 tutorial, assumes each capability needs a special opt-in line on every request.

That assumption is out of date for the Claude API. A beta header is a request header that opts into a feature still in beta, and as of February 17, 2026 none of these features required one:

- the web search tool
- the web fetch tool
- the code execution tool
- programmatic tool calling
- the tool search tool
- tool use examples
- the memory tool

The engineer can build the assistant on any mix of these seven without sending a beta header for them. Other features that are still in beta keep their own header requirements.